**When Claude Opus 5.6 overlooks a decision or handoff note**

You pass a decision or a handoff note into a Messages API conversation, and Claude Opus 5.6 carries on as though it weren't there. Look at where the text sits. This can happen when it is delivered in a system message directly following tool results. The fix is an introductory line: open that system message with a line presenting the text before the text itself.